The named export `toFile` is imported alongside the default `Anthropic` export of the Anthropic TypeScript SDK. For in-memory bytes, meaning a `Buffer` or a `Uint8Array`, it takes three arguments: the data, a file name, and an options object with `type`. Its awaited return value is passed as `file` to `client.files.upload()`.

```typescript
import Anthropic, { toFile } from "@anthropic-ai/sdk";

const client = new Anthropic();
await client.files.upload({
  file: await toFile(new Uint8Array([0, 1, 2]), "file", { type: "text/plain" })
});
```